**How the assistant asks for a tool in MCP sampling**

When the assistant in Model Context Protocol (MCP) sampling wants the weather for Paris, it emits a block that names the tool and supplies arguments matching that tool's input schema:

```json
{"type": "tool_use", "id": "call_abc123", "name": "get_weather", "input": {"city": "Paris"}}
```

All four fields shown must be present, and a `_meta` field may be added. The schema calls this block `ToolUseContent`. Protocol version 2026-07-28 deprecated it through SEP-2577, with the specification keeping it for twelve months or longer.